While estimating costs for a board-game rules assistant, a developer hits a question. Every request in her bulk job begins with the same cached rulebook, and a handful of requests get declined by a safety classifier. She assumes that resending them to a different model will not charge her for caching the rulebook a second time.

For Claude Message Batches that assumption is wrong. A batch refusal, which appears as a `succeeded` result with stop reason `refusal`, comes with no fallback credit token. Without that credit, the retry on the other model pays to write any prompt cache again.

Her estimate should therefore include a fresh cache write for the rulebook when refused requests move to a second model such as `claude-opus-4-8`. Her code also has to perform the move, since batches have no server-side fallback.